A scientist who wants a structured way to learn to work fluently with AI can set aside roughly 3 hours for a 40-lesson program on Claude Academy. No completion badge is awarded at the end, and the program carries a beta label. Its name is AI Fluency for Scientists.